**Would a bigger size allowance clear every `truncated` flag?**

*I treat `truncated: true` in Compliance API local session transcripts as "too long". Yet tiny blocks have it.*

Length is only one cause. In these transcripts (Claude Enterprise only), the flag also means that something was left out, in three situations:

- **Placeholders.** An image, PDF, or other binary or structured block becomes a `text` block reading `[<block type> content not shown]`, for instance `[image content not shown]`.
- **Tool results.** When non-text items are replaced by an `[N non-text item(s) not shown]` entry, the `tool_result` block is flagged.
- **Citations.** A `text` block whose citation metadata was dropped is flagged, although the text itself is still returned.

A short block with the flag is therefore normal.